**A colleague told me that with Eraser in Claude I can just explain my system in plain words and get a diagram back. That sounds a bit too easy. Is it really what it does?**

Your colleague has it right, going by the Eraser listing in the Claude marketplace. The listing says you can "describe a system in natural language and have your agent generate a complete diagram", where the agent is the AI assistant doing the work for you. It names two further uses. One is creating rich technical docs, with either code or conversations as the starting material. The other is managing files across your Eraser workspace.